Hana syncs changes to Claude Code secrets into her team's wiki. After someone merely renamed a secret, her script wiped its list of allowed servers, because the event arrived with no host list.

The `ccr_agent_proxy_credential_updated` activity in the Compliance API feed (`GET /v1/compliance/activities`) records a settings change to a Claude Code agent proxy credential. Its `host_constraint` array is populated only when the update changed the host name patterns, so an empty list after a rename says nothing about hosts. `updated_fields` names the settings included in the update, "display_name" or "host_constraint", and `display_name` holds the name after the update.

```json
{
  "type": "ccr_agent_proxy_credential_updated",
  "display_name": "Staging API",
  "updated_fields": ["display_name"]
}
```

Hana now overwrites hosts only when the event carries them. That list holds at most 100 entries, and `host_constraint_truncated` flags a larger configured set.